**Removing a remembered MCP approval on an SSH host**

Suppose a user of Claude Desktop on 3P chose **Always allow** for a managed MCP server's tool during a Code session on an SSH host and now wants to withdraw it. From version 20.10192.0, the app can carry that approval into later sessions on the host if the device's OpenSSH client made the connection. To delete it, the user opens **Settings > Code** and looks under **Allowed connector tools for SSH**.